**How to give a Managed Agents session a CSV file in PHP and inspect its events**

Getting a local file into a Claude Managed Agents session takes two calls in the PHP SDK (1.0.0 or later): an upload that produces a file ID, and a session creation that mounts that ID at a path. The steps assume an existing agent (`$agent`) and environment (`$environment`).

**1. Upload the file.** Wrap an open file handle with `FileParam::fromResource`, state the content type, and pass it to `$client->files->upload`. The ID is on the returned object.

```php
use Anthropic\Beta\Sessions\BetaManagedAgentsFileResourceParams;
use Anthropic\Core\FileParam;

$csvPath = 'data.csv';
$file = $client->files->upload(
    file: FileParam::fromResource(fopen($csvPath, 'r'), contentType: 'text/csv'),
);
echo "File ID: {$file->id}\n";
```

**2. Mount it when creating the session.** Session creation lives under `$client->beta`. The `resources` array takes a `BetaManagedAgentsFileResourceParams` naming the uploaded file and the path at which it is mounted.

```php
$session = $client->beta->sessions->create(
    agent: $agent->id,
    environmentID: $environment->id,
    asyncTools: ['type' => 'enabled'],
    resources: [
        BetaManagedAgentsFileResourceParams::with(
            fileID: $file->id,
            mountPath: '/data.csv',
        ),
    ],
);
```

**3. Check what the session has done.** After a user message has been sent, the application can poll the session's events instead of holding a stream open. Listing events and iterating with `pagingEachItem()` yields them one at a time, each with a type and an ID.

```php
foreach ($client->beta->sessions->events->list($session->id)->pagingEachItem() as $event) {
    echo "{$event->type}: {$event->id}\n";
}
```

The two imported classes come from different namespaces: `FileParam` is in `Anthropic\Core`, and the resource class is in `Anthropic\Beta\Sessions`.